Claude can reach private MCP servers through a firewall with no inbound ports open when the connection starts from inside the network. In MCP Tunnels (private beta), that job belongs to Cloudflare's tunnel agent, cloudflared, which connects only outward, to Cloudflare's edge. The agent is one half of what the customer deploys. The other half is an Anthropic-provided component called the MCP Gateway.